Overnight jobs at a vineyard write tasting notes in bulk, pulling harvest data from a remote tool server. After an admin disabled remote tool access with the storefront chat in mind, the developer assumed that the bulk job and a separate cellar-planning agent would keep working.

Both are affected. The admin turned off **Allow access to the MCP connector** on the Claude Console's **Capabilities** page. The MCP connector (beta) links Claude to remote Model Context Protocol (MCP) servers, and the setting covers more than direct Messages API calls, which fail with `organization_mcp_servers_disabled` when they include `mcp_servers`.

In a message batch, each request that includes `mcp_servers` gets an `errored` result. In Claude Managed Agents, sessions can't use MCP servers. The setting is available only on the Claude API, Claude Platform on AWS, and Claude Models on Google Cloud (Anthropic managed), and a change can take up to an hour to apply.